**How to invite people by email to a Claude Team or Enterprise organization**

Sending an invitation from organization settings requires the Admin role or higher. Organization Admins manage people in Organization settings > Members, while Organization settings > Billing is open only to Owners and Primary Owners.

1. Open Organization settings > Members and click "Add member."
2. Type the person's email address. It has to use one of your organization's allowed email domains.
3. Choose a seat type. The selector lists only the seat types that your plan already owns. If every seat of the type you pick is assigned, you are prompted to purchase one.
4. Set the member's role and permissions.
5. Click "Add members" to send the email invitation.

For a group of new colleagues, click "Bulk add" and type or paste their addresses, separated by commas or new lines.

**The Custom role (Enterprise plans).** At step 4, Enterprise organizations have one more choice of role, "Custom." A member with this role gets access through group memberships and custom roles. To check exactly what such a member can reach, open the "⋮" menu on the right side of their row and select "View effective role."

**After you send the invitation.** The pending invitation takes up one of your available seats right away, whether or not the person has accepted. It stays valid for 21 days. Someone who lets that period pass without accepting must be invited again.